Keeping `mcp_oauth` credentials refreshed and hearing about vault lifecycle events both became possible on May 6, 2026 in Claude Managed Agents, the beta harness that runs Claude as an autonomous agent. The first need was met by vault credential background refresh, announced for that credential type. The second was met by webhooks, which carried session lifecycle events among their event types too.